**Our PKI normally signs through an intermediate and avoids wildcards. Does that work for a Claude Enterprise MCP tunnel's "Your own server certificate" option?**

Avoiding wildcards works, but the intermediate doesn't. You issue `tls.crt` and `tls.key` directly from the self-signed root certificate authority (CA) that you dedicated to the tunnel, and they have to meet all the tunnel's server certificate requirements.

For names, there are two choices:

- The wildcard `*.<your-tunnel-domain>`.
- The hostname of each route, such as `docs.abc123.tunnel.anthropic.com` for a route named `docs`.

A route is a named entry in `values.yaml` that points to one of your servers, and without the wildcard every route's hostname must appear on the certificate. Copy the domain from the tunnel's page in claude.ai.